After publishing her first community skill, a clinic supervisor named Helen hears from a colleague that it shows a warning on installation and again when it is run. The skill includes a folder of statutes, but she added no information about when she checked them.

Two rules of the legal-builder-hub plugin in Anthropic's claude-for-legal repository apply to her. First, the hub's skills-qa review rates a skill as "Some Concern" when it has bundled `references/` and no `last_verified` field, which is the date the author last confirmed those references were current. Second, a skill lacking the freshness fields is flagged "freshness unknown", and the hub warns the user both at install and at invocation.

Helen's fix is to verify the statutes against their sources and then add `last_verified`, `freshness_window`, `freshness_category` and `verified_against` to the frontmatter of her `SKILL.md`.